**An exception to "don't match error text"**

Checking for `invalid_request_error` won't separate a failed thinking block from other 400 errors on the Claude API, because every 400 has that type. Nor is there an `error.details.error_code` to read for this failure, which arises on preserved-thinking models such as `claude-opus-5-6` when content before a thinking block changed. Code must therefore read the `message` field, contrary to the usual advice. Since the surrounding wording can change, compare against one phrase alone: "The block is bound to a different conversation".